**`fallbacks` in batch requests**

The `fallbacks` parameter turns on server-side fallback, the Claude API beta that retries a refused request on another model. Batch requests don't support it. The rejection covers more than the request at fault: when any one request in a batch sets the field, the API turns down the whole batch with a 400 `invalid_request_error`. Its message has this form:

```text
requests[{index}] (custom_id='{custom_id}'): The `fallbacks` parameter is not supported for batch requests.
```